**Claude Managed Agents: beta status and platforms**

Claude Managed Agents is in beta, with the beta header `managed-agents-2026-04-01`. The beta is offered on four platforms: the Claude API, Amazon Bedrock, Claude Platform on AWS, and Claude Models on Google Cloud (Anthropic managed). On Amazon Bedrock, some of the security settings are not available or have other defaults, so check what differs there first.